**Q: AskUserQuestion isn't available to my agent. Claude Agent SDK for TypeScript, with `tools: ['Bash', 'Read', 'Edit']`. What's wrong?**

Your list leaves it out. The `tools` option sets the exact built-in tools that the agent has, and an array of names acts as a strict allowlist. An app that uses `tools` enables AskUserQuestion by including its name in the list:

```ts
tools: ['Bash', 'Read', 'Edit', 'AskUserQuestion']
```

Check your installed version too. Support for the AskUserQuestion tool was added in version 0.1.71 of the Claude Agent SDK for TypeScript, after the `tools` option appeared in 0.1.57. An allowlist written between those two releases predates the tool, so it needs the extra entry.